A Claude response can begin in the middle of an XML tag, like this first line of a sales report:

```xml
"total_revenue">$842,567.00</metric>
```

The opening is missing because the developer already wrote it. The `Assistant` turn held `<report>`, `<summary>` and then `<metric name=`, and the output picked up at that point without restating those tags. Continuing this way is how prefilling behaves on models that support it, a group that leaves out Claude Mythos Preview and Claude 4.6 and later models.